D&B Finance Analytics rests on two foundations named in its Claude marketplace listing. It is anchored by the D‑U‑N‑S® Number, which the listing calls a global standard, and it is powered by the D&B Commercial Graph™. On that basis, the listing claims, the product helps organizations reduce ambiguity, improve consistency and make more confident commercial credit decisions at scale. Use of the product requires a D&B Finance Analytics license.